An operations engineer at a furniture retailer wants Claude to query two inventory services from a Slack channel. Her request to store the access key for both addresses is refused with `credential_host_restricted`, and her first idea is to delete whatever rule is in the way.

The Claude Tag API, a beta for organizations on a Claude Enterprise plan, returns this error when one of the organization's bundles blocks a host listed for the credential. A bundle groups credentials and domain entries, and a domain entry can allow or block a host.

She has two options. She can leave the blocked host out and send the request again. Or she can check why the host is blocked before she changes that entry; `GET /bundles/{bundle_id}/domains`, under `https://api.anthropic.com/v1/organizations/claude_tag`, lists a bundle's domain entries. Some entries can be changed only in claude.ai, so an API call may not be enough.